**Before I add AdisInsight to Claude, I'd like to know exactly which tools it exposes. What are they called?**

The AdisInsight connector, a Springer Nature-powered service for pharmaceutical drug and clinical trial intelligence, provides seven tools according to its Claude marketplace listing:

- `search_drugs`
- `get_drug`
- `search_trials`
- `get_trial`
- `search_drug_companies`
- `search_trial_companies`
- `generate_chart`

Four of the names begin with `search_`, covering drugs, trials, drug companies and trial companies. Two begin with `get_`, one for a drug and one for a trial. The seventh, `generate_chart`, is the only tool named for charting.